A mistaken `RoleDigest` (the 20-character role-name value) on an Enterprise Frontier Safeguards (EFS) storage stack can be corrected while "Test setup" has not yet passed: remove the CloudFormation stack and the unused S3 bucket, then deploy again. The stack must be called `anthropic-storage-<RoleDigest value>`, with the same correct value passed as the parameter. An existing stack named differently cannot accept the template and should be left alone while Anthropic is contacted. A naming mismatch alters nothing and shows up as an error about `Fn::Select`.